**Five minutes passed with no sync event. Nothing to save, then?**

*My poll for `session.files_synced` on a self-hosted Claude Managed Agents server hit its limit. I know the event is skipped when a turn changes no outputs, so I'm about to delete the session.*

Hold off, because a timeout has a second possible cause. The turn may have changed no outputs, but the server might also still be copying them. Deleting a session deletes its outputs, so check that you have every file first. List the session's files with the `managed-agents-2026-04-01` and `self-hosted-files-2026-12-09` betas, download the agent's outputs, and look at `session.error` events for any that the server couldn't store. Delete only after that. File events such as `session.files_synced` are in preview and subject to change.